The tres-cost-basis skill in the TRES Finance plugin for Claude Code tells Claude to check the calculation status with `costBasisGetStatus` before running a cost basis calculation. With `IN_PROGRESS`, Claude says the calculation is already running and offers to wait. With `DONE`, Claude shows when it last finished and asks whether to recalculate or view the existing results. With `ITEM_NOT_FOUND`, the organization has never calculated, so Claude triggers the calculation directly.